For `web_fetch` to retrieve a URL on self-hosted Claude Managed Agents, the URL has to have come from a user message, a custom tool result, a search result or a fetched page. A system prompt, a file and an MCP tool result don't qualify as origins. When a URL appears only in one of those three places, send it in a user message so the agent can fetch it.